Prompt A scored 84% and prompt B scored 86% on a fitness app's workout-plan tests, each from one pass through the Claude API. The product manager is ready to ship B.

Those two numbers cannot yet support the choice. A single rep, meaning one trial of each case, gives a point estimate with no error bar. If repeated runs of prompt A alone wander by three points, a two-point gap sits inside that spread, and differences smaller than the run-to-run spread are not meaningful.

Two requirements follow for the evaluation. The runner must support multiple reps, so that each prompt is tried several times on the same cases. Every reported number must also carry an interval. Once both scores come with intervals, the team can see whether B's lead is larger than the noise.